**Does `scan_unavailable` tell me my plugin was never scanned?** *I'm fairly new to the Claude Plugins API. My version's `content_scan` reads `errored` with that reason, and I was about to upload the plugin again.*

Hold off on the upload, because `scan_unavailable` covers two situations. Either the scan could not run, or its result is unavailable at the moment. When scan results are unavailable, every scanned version in the response reads `scan_unavailable`, even a version whose scan is `completed`, so your version may well have been scanned.

Check the unavailable result before you do anything else. Begin by reading the version again after a few minutes, and act on the new result if it has changed. Requests that send the `ce-plugins-2026-09-01` beta see this value spelled with a hyphen.